An attached file or a long pasted passage can be invisible in a remote session transcript from the Claude Enterprise Compliance API: user messages omit them and usually give no hint of them. When a chat in the unified Claude experience continues in such a `cowork_remote` session, the chat record lists those items in `files`. Either record may contain something the other lacks, so retain both even though most of the work appears twice. The chat, including the part that ran in the cloud, comes from the Compliance API chat endpoints.